"PRs with Claude Code" is a summary metric in the Claude Code analytics dashboard for Claude for Teams and Claude for Enterprise. It covers merged pull requests that contain at least one line of code written with Claude Code. Two cards present it: one shows the count, and the other shows the share of all merged PRs. It relies on contribution metrics, which are in public beta and need the GitHub integration.